**Q: Witness mentions a meeting. No calendar invite in the batch. What does the claude-for-legal investigation skill do with that?**

It logs an evidentiary gap. The internal-investigation skill in Anthropic's employment-legal plugin lists this as the seventh of its document pull criteria: a document type that prior accounts mentioned but that has not yet appeared in the document set. A meeting raised in an interview with no calendar invite reviewed is the skill's own example. Unlike the other six criteria, this one does not produce a surfaced document. Claude is told to record the missing item as a gap, meaning a document or source that should exist but hasn't been found, and the count of new gaps appears in the report after the batch.